Permission errors in the Claude API's text editor tool (`str_replace_based_edit_tool`) can arise while creating, reading or modifying files. The tool runs in your own environment, so your application meets the permission problem and passes it on to Claude in a `tool_result` block that has `is_error` set to `true`. For a failed write, the block could look like this:

```json
{
  "type": "tool_result",
  "tool_use_id": "toolu_01A09q90qw90lq917835lq9",
  "content": "Error: Permission denied. Cannot write to file.",
  "is_error": true
}
```